**Why a `high` versus `high` benchmark misleads**

Running two models at the same effort label looks like a controlled test, but it is uneven for Claude Sonnet 4.6 and Claude Sonnet 5. The intelligence that Sonnet 4.6 shows at `max` is roughly what Sonnet 5 reaches at `high`, and the Sonnet 4.6 `high` level is roughly what Sonnet 5 reaches at `medium`. The quantity to match in a benchmark is observed thinking length. Effort here is the parameter that trades capability for speed and cost.